A customer-managed key, once created and registered with Anthropic, can be selected under **Encryption key** on a workspace's Data retention page in the Claude Console. Doing so encrypts the data of that Enterprise Frontier Safeguards (EFS, beta) workspace on Claude Platform on AWS with your own key. The attachment is permanent, and it turns off some features. Read the limitations of customer-managed keys before you save the workspace's settings.